**Cancelling a long job that Claude moved out of the way**

Yusuf, a database administrator, asked Claude Code to run a lengthy reindexing job through a connected tool. After a couple of minutes Claude moved on to other work, and Yusuf realized he had picked the wrong table.

Claude Code had moved the MCP (Model Context Protocol) tool call to a background task, as it does for main-conversation calls that pass two minutes. Yusuf runs `/tasks` to follow or stop it. If he stops it, Claude doesn't get the result, and the server may still finish the work, so he should check the database himself.

Exiting the session also ends the background task. MCP tasks, which are long jobs that an MCP server runs itself, behave differently: on a remote server they keep running after he exits.